**Q: Zoom Video SDK, web. A remote user toggles their camera. How do I react?**

Handle `peer-video-state-change`, which the Zoom Video SDK for Web fires when another participant's video state changes. Its payload carries `action` and `userId`. When `action` is `'Start'`, the participant turned video on, so you attach it and append the returned element to your container. When `action` is `'Stop'`, the participant turned video off, so you detach it. In this code, `client` is the SDK client and `stream` comes from `client.getMediaStream()`:

```javascript
client.on('peer-video-state-change', async (payload) => {
  const { action, userId } = payload;

  if (action === 'Start') {
    const element = await stream.attachVideo(userId, VideoQuality.Video_360P);
    container.appendChild(element);
  } else if (action === 'Stop') {
    await stream.detachVideo(userId);
  }
});
```

`VideoQuality` is imported from `@zoom/videosdk`.